Suppose a security team approved for Anthropic's Cyber Verification Program calls Claude through Amazon Bedrock and also through Claude Platform on AWS, all from one AWS account. The team doesn't need a separate link per platform, because a single link to that account includes both. The feature is linked cloud accounts, and the item entered in the Verification Portal is the AWS account's ID. The program's access levels are still turned on per account under **Access on linked accounts**, and the link can't add the program to a platform where it isn't offered.